**Q: Panicking a little. The admin login steps had me unset my Claude API key variable. Have I wiped it for every terminal?**

You haven't. In an `ant` CLI sign-in with the `org:admin` scope for a Claude Console organization, `unset ANTHROPIC_API_KEY` and `export ANTHROPIC_AUTH_TOKEN` change environment variables only in the shell where you ran them.

The simplest way to undo both is to close that shell. If you want to keep working in it, remove the token and then set `ANTHROPIC_API_KEY` again if you use it:

```bash
unset ANTHROPIC_AUTH_TOKEN
```

The active profile behaves differently. The login command makes the `admin` profile active for your other shells as well, so switch it back as a separate step.